An interface for Claude Managed Agents (beta) can indicate that the agent is advancing through extended thinking, but the event behind that indicator, `agent.thinking`, is a progress signal without any thinking content. The blocks that make up the agent's actual reply come in `agent.message`. If the conversation history gets compacted so that it fits the context window, the event announcing this is `agent.thread_context_compacted`.